**Seeing deployment risk before shipping code**

A developer who wants to know how risky a change is before shipping it can compare the uncommitted diff with incidents already logged in PagerDuty. The claude.com plugin marketplace lists a plugin for this purpose, which turns that comparison into a score. It needs a PagerDuty API key in order to work. PagerDuty itself is the maker, and the plugin's name is PagerDuty Pre-Commit Risk Score.